After lunch, a command that listed organization members all morning starts returning 401. The admin of a team making comic-translation software had signed in to the `ant` CLI with `ant auth login --profile admin --admin`, exported a token, and left the terminal open.

The token in `ANTHROPIC_AUTH_TOKEN` is short-lived, and nothing renews it inside that variable. Recovery has two steps, tried in order.

First, rerun the export, which gets a new token if the old one has expired:

```bash
export ANTHROPIC_AUTH_TOKEN=$(ant auth print-credentials \
  --profile admin --access-token)
```

Second, if requests to Claude Platform still return 401, sign in again with the same `ant auth login` command used originally, and then rerun the export. An admin who signed in with `--scope "org:admin"` in place of `--admin` repeats that version.